# Briefing for an engineering manager: reading review metrics after a move to Claude Sonnet 5

**What you may see.** Your team's automated code reviewer was tuned for an earlier model. After switching it to Claude Sonnet 5, the dashboard might show recall falling at first. Recall is the portion of real bugs that the reviewer reports. Precision, the portion of reports that are correct, may be up on the same dashboard.

**How to interpret it.** That pairing is the expected pattern when the review prompt is conservative. Precision typically rises on Claude Sonnet 5 under such a prompt, and measured recall can fall even though the model has become better at finding bugs. The drop is likely an effect of the harness, meaning the prompts and stages around the model, and not a capability regression. Claude Sonnet 5 might look into the code just as deeply, identify the bugs, and stay silent on findings that it rates below the bar the prompt states.

**What to ask the team.**

1. What reporting bar does the prompt state? That bar decides which identified bugs reach the report.
2. Does the pipeline have a separate verification, deduplication or ranking stage? If it does, the prompt for the finding stage should tell the model explicitly that its job there is coverage and not filtering.
3. How will a fix be confirmed? The team should iterate on prompts against a subset of its evals or test cases and show a gain in recall or in F1 score, the metric that blends precision and recall.